Code that is already running and paused for your answer can look, in a Claude Messages API `tool_use` response, just like a server tool that has not begun: both leave a server tool block without a result beside a client `tool_use` block. In the paused case, the code inside the `code_execution` tool requested your tool, and returning `tool_result` blocks lets it pick up where it stopped. The client block's `caller` field names the `code_execution` block responsible. This is how responses behave with programmatic tool calling.